Priya builds a dashboard for a tutoring company and wants it to react the moment a Zoom lesson begins. She has Claude and the partner-built Zoom plugin from Anthropic's knowledge-work-plugins GitHub repository, and she wonders which part of the plugin covers a connection that stays open to Zoom.

That part is the `setup-zoom-websockets` skill, invoked as `/setup-zoom-websockets`. It is a reference skill about Zoom WebSockets, a persistent connection that carries Zoom events to an app. Its description says to use it after routing to a low-latency event workflow, and it names three reasons that can make WebSockets preferable to webhooks, which are one-time HTTP POSTs from Zoom: persistent connections, faster event delivery, or security constraints. Priya's wish for faster delivery is one of those reasons, so the skill fits once routing has placed her project in a low-latency event workflow.